**Q: How is Claude supposed to know which of my backend functions exist and what arguments they take? I'm working with the Anthropic Java SDK.**

You describe them with JSON schemas, one for each external tool or function that you want to expose. This is the tool use feature of the Claude API. The schemas you define are what the model relies on to determine when a tool should be used and how to use it. Where a call is appropriate, the response can carry instructions for calling the tool, with parameters, in place of plain text.

If your Java code needs those parameters to match the shape you declared, tool use supports a "strict" mode. Strict mode makes the model's JSON output follow the JSON schema that you supplied in the input parameters.